A platform engineer at a publishing house, Tomasz, has been asked to register a new key setup for his company's organization on the Claude API, and he wants to know which call does it and who will own the result. The call is Create External Key, listed among the beta organization endpoints of the Claude API reference:

```
POST /v1/organizations/external_keys
```

This request creates an external key config, and that config is owned by the caller's organization. The path carries no ID, unlike the calls that act on an existing config. Tomasz should watch the method, because a `GET` to the same path lists configs and creates nothing. A `POST` to the longer path `/v1/organizations/external_keys/{external_key_id}` is also a different operation, which updates a config that already exists.